Marcus built an internal review tool on the Agent SDK, and one day its model dropdown stops having any effect. His log shows only `Model switch blocked by a PreModelSwitch hook`, with no mention of which model was requested.

A PreModelSwitch hook is a Claude Code hook that can approve a requested model switch, deny it, or ask for confirmation. When it doesn't approve, the session keeps its current model. The message comes in two forms. A switch typed as a command names the target model:

```text
Model switch to Opus 4.6 was blocked by a PreModelSwitch hook: Opus 4.6 is retired for this project. Use a newer model.
```

A switch that came from an Agent SDK host or from Remote Control produces the shorter form that Marcus saw, which leaves out the target model. To find what refused the switch, he should read the reason after the colon.